**Uploading a PDF and Referencing It in a Message with the Anthropic Java SDK**

The Claude Files API stores a file and assigns it an ID that a message can point to. It is out of beta. In Java, you reach it through `client.files()` with no beta header, provided that your project uses Anthropic Java SDK version 2.56.0 or later.

First, add the imports. The two file classes, `FileMetadata` and `FileUploadParams`, live in `com.anthropic.models.files`. The document block class, `DocumentBlockParam`, belongs to the messages package, `com.anthropic.models.messages`.

Second, upload the file. Build a `FileUploadParams` with the path to the PDF and hand it to `client.files().upload(...)`. The call returns a `FileMetadata` object, and its `id()` method gives the file's ID.

Third, turn that ID into a document block, the piece of message content that refers to the stored file. Pass the ID to `fileSource(...)` on the `DocumentBlockParam` builder.

```java
import com.anthropic.models.files.FileMetadata;
import com.anthropic.models.files.FileUploadParams;
import com.anthropic.models.messages.DocumentBlockParam;
import java.nio.file.Paths;

FileMetadata meta = client.files().upload(
    FileUploadParams.builder()
        .file(Paths.get("/path/to/doc.pdf"))
        .build());

DocumentBlockParam doc = DocumentBlockParam.builder()
    .fileSource(meta.id())
    .build();
```

The variable `doc` is now the reference that your message uses for the uploaded PDF. Notice that the block is built from `meta.id()`, the value that the upload returned. The local path appears only in the upload step.